Marta maintains her agency's booking site alone, so nobody is around to look over her changes before she commits. She usually rereads her own work the next morning and hopes to spot mistakes.

In the Code tab of the Claude Desktop app, Claude can give that second look. She types the command into the prompt box:

```
/code-review
```

Once the review finishes, the findings show up in the conversation. If she agrees with them, she can write a follow-up in the same prompt box, such as "Fix the issues the review found." Asking for fixes this way works in every type of session, whether it runs on her machine, in the cloud, over SSH, or in WSL.